What a student receives in a formative math check is minimal: prompts, answer choices or space to respond, and a line for name and date. Nothing marks where the material came from, and no source is named, in the student's copy or in the guide written for the teacher. Those limits form the final entry in the cross-cutting checklist that Claude applies under k12-check-for-understanding, a skill in Anthropic's k12-teacher-skills repository.